Exploring a big archive of legal documents with Claude raises two practical concerns: how efficiently documents get ranked for retrieval, and how much context the search consumes. One advanced retrieval-augmented generation (RAG) approach improves on traditional RAG methods in both respects. It works from concise summaries that Claude writes for each document and then ranks against the query, and it goes by the name summary indexed documents.